Giving a task to an agent in a Claude Managed Agents (beta) session is done by sending an event. The instruction is wrapped in a text block, the block goes in the event's `content` list, and the event goes in the `events` list of the send call. With the session's event stream already open, the Python code looks like this:

```python
client.beta.sessions.events.send(
    session.id,
    events=[{"type": "user.message", "content": [{"type": "text", "text": "Save the numbers to fibonacci.txt"}]}],
)
```

The type value that marks the event as the user's turn is `user.message`.